Stay in the browser that Claude opened, leave Plaid's page without reloading it, and, when you began in Claude Desktop, confirm that the browser is signed in to the same Claude account. Plaid is the network through which Claude connects to banks, and it opens in the default browser from Claude Desktop or in a browser tab on Android. Those steps address a failed bank link from Claude Desktop or Android in Personal Finance, Claude's US-only beta for Pro, Max and Ultra plans.